**I thought file paths stayed out of Claude Code telemetry unless we opt in. Why is our policy helper's path showing up?**

That attribute doesn't depend on the opt-in. In the `claude_code.managed_settings_resolved` event (Claude Code v2.1.274 or later), `managed_settings.helper.path` carries the helper's configured `path` whenever Claude Code selected a helper, with or without `OTEL_LOG_MANAGED_SETTINGS`.

Two related attributes describe the same helper. `managed_settings.helper.entry` reads `"policyHelper"` if Claude Code selected a `policyHelper`, and the attribute is missing when it selected none. `managed_settings.helper.applied` reads `"output"` as long as the helper's own output is acting as the managed settings, and `"none"` when it isn't.